The restock skill in Anthropic's Small Business plugin renders its reorder plan, by default, as a visual artifact: an HTML page in the house style. The lead stat tile shows the total committed, in dollars. Each SKU (stock item) gets a row with its velocity, stockout date and reorder size set in tabular-nums, and anything already inbound carries a pill. Purchase order documents and any import file ride along as working files, not as second deliverables.